Consider an agent in Claude Managed Agents that should search only `docs.example.com` and `arxiv.org`, with an approximate US location in the Los Angeles time zone. It should also never fetch from `ads.example.com`, and fetched text should be capped at 50000 tokens. All of this is expressed through two `configs` entries on the prebuilt toolset, `agent_toolset_20260401`:

```json
{
  "type": "agent_toolset_20260401",
  "default_config": { "permission_policy": { "type": "auto" } },
  "configs": [
    { "type": "web_search", "name": "web_search", "enabled": true,
      "allowed_domains": ["docs.example.com", "arxiv.org"],
      "user_location": { "type": "approximate", "country": "US", "timezone": "America/Los_Angeles" } },
    { "type": "web_fetch", "name": "web_fetch", "enabled": true,
      "blocked_domains": ["ads.example.com"],
      "max_content_tokens": 50000 }
  ]
}
```